The social-content-engine skill, part of Anthropic's Small Business plugin, tells Claude to flag conflicts in the content calendar before presenting it to the owner. It names three conflicts to look for: two posts on the same day for the same product, a promotional post landing on a holiday, and a sale post dated after the sale ends.